**Our weekly report counts every `dismissed` connector decision as a rejected request, and the total looks high. Is that logic sound?**

It overcounts if anyone sets blocks. In the Activity Feed, `admin_connector_request_resolved` records `dismissed` when an API key or an owner denies a connector request, and it records the same value when a connector is blocked from requests. The activity doesn't say whether a block was involved. To see which connectors your organization has blocked, read them from the Connectors API:

```http
GET /v1/organizations/connector_request_blocks
anthropic-beta: ce-connectors-2026-09-16
```

A Compliance Access Key with `read:compliance_org_data` can make this call while the Compliance API is on. The Connectors API is part of the Admin API, is in beta for Claude Enterprise organizations, and isn't available with HIPAA readiness enabled.